Who tells Claude Opus 5 when to use subagents in a Claude Code or Claude Agent SDK harness? The answer depends on the system prompt. If you supplied your own, the responsibility is yours, and the same is true if you supplied none. You then write guidance on handing work to these helper agents, such as "Do not delegate work you can finish yourself in a handful of tool calls." Claude Code contributes its own delegation instruction on Claude Opus 5 only when the harness uses the `claude_code` system prompt preset.